# Lab exercise: repair this message

An agent built on the Claude Messages API with `claude-opus-5-6` uses async tools. Its crawl call (`toolu_01`) already received a first result with `status: "running"`. Claude then called the wait tool (`toolu_02`), and the application held that call unanswered. Two progress outputs arrived just as the user asked a question. The draft `content`:

```json
[
  { "type": "tool_result", "tool_use_id": "toolu_02", "content": "A result arrived." },
  { "type": "tool_result", "tool_use_id": "toolu_01", "content": "Job 5 still running: 40 pages.", "status": "running" },
  { "type": "tool_result", "tool_use_id": "toolu_01", "content": "Job 5 still running: 90 pages.", "status": "running" },
  { "type": "text", "text": "How far along is it?" }
]
```

**Repair 1.** A message holds one result per call. Merge the two outputs, put a line break between the texts, and use the newest `status`. This merge applies to late outputs only, never to the call's first running result.

**Repair 2.** The crawl stays running and the user has interrupted, so Anthropic recommends a space plus a fixed passage at the end of the wait answer:

```json
[
  { "type": "tool_result", "tool_use_id": "toolu_02", "content": "A result arrived. If a message from the user follows that you have not answered and it needs a tool call, make that call now. Otherwise write your reply in a response with no call, even if you can only say that the work is still running. Do not call wait in that response." },
  { "type": "tool_result", "tool_use_id": "toolu_01", "content": "Job 5 still running: 40 pages.\nJob 5 still running: 90 pages.", "status": "running" },
  { "type": "text", "text": "How far along is it?" }
]
```

**Variation.** Suppose the question comes while Claude is calling other tools. No wait answer exists to hold the passage, and Claude's reply often fails to reach the application. Save a question that can wait until Claude ends its turn or makes `wait` its only call. Text that precedes a `wait` call doesn't always arrive as a `text` block either.